Comparing two fitting methods is easier when both lines sit on the same points and move at once. A learner who has placed points on a regression scatter in Claude.ai can keep those points and ask Claude to add a robust regression, another way of fitting a line, alongside the first. Dragging the outlier then shows each line reacting in its own way while both remain on screen. The request is to overlay a second thing on the same canvas.